On a device where nothing but Claude Desktop can reach an SSH host, the app's download feature can become a route for removing files from the host in bulk. That happens when downloads have no size cap and cover every type that Claude Desktop doesn't refuse, which is what `remoteFileDownloads` set to `all` permits in Claude Desktop 5.1231.0 or later. Administrators of these devices should choose `limited` instead, and deliver it somewhere that users can't edit.